**Design note: a CI job that syncs and exercises Claude Managed Agents definitions**

*Context.* Agent definitions are checked in to a repository. A Python CI job pushes them to Claude Managed Agents with the `anthropic` SDK under the `managed-agents-2026-04-01` beta header, then runs one trial session in which a coordinator agent delegates to child agents.

*Decision 1: no `version` on updates.* The `version` argument of `agents.update` is a concurrency key that can be left out. The CI job is the only flow that owns these agents, which is the case where omitting it fits. If a second writer becomes possible, the job must start supplying `version`. A mismatch then returns a 409, and every update starts from a known state.

*Decision 2: children first, coordinator last.* The coordinator's `multiagent` roster pins child versions, and updating the coordinator re-resolves it against the latest ones.

*Decision 3: every stream loop has a terminated exit.* An unrecoverable session error must end the job's loops and not leave a stream open. The two stream types use different event names:

| Stream | Idle event | Terminated event |
|---|---|---|
| Session | `session.status_idle` | `session.status_terminated` |
| Child thread | `session.thread_status_idle` | `session.thread_status_terminated` |

Each loop breaks on both events in its row.

*Decision 4: archive after idle.* When the trial completes, the job waits for the session to reach idle status and then archives the session and the environment it ran in:

```python
BETAS = ["managed-agents-2026-04-01"]
client.beta.sessions.archive(session.id, betas=BETAS)
client.beta.environments.archive(env.id, betas=BETAS)
```